A developer has inherited a ten-year-old billing service, and nobody ever wrote down what it must be protected against. She wants a first draft without weeks of research.

Anthropic's May 27, 2026 guide "Using LLMs to secure source code" calls this bootstrapping, the first step in building a threat model with Claude Opus:

1. Feed the model what a new security engineer would get on day one: architecture docs, wikis, entry points, git history and past vulnerabilities. This helps because implicit knowledge, trade-offs and design decisions are hard to infer from code alone.
2. Ask for a threat model that includes the system context, assets, entry points and trust boundaries.
3. Have the model cluster past bugs and list the relevant vulnerability classes.

The finished document should record which vulnerabilities the team does and doesn't care about, and why.